Daniel is a technical writer who speaks his prompts aloud and stops often to check his notes. The microphone used to shut off during those pauses, and long explanations were cut short after a couple of minutes.

Claude Code 2.1.332 extended the limits of tap-mode voice dictation. The microphone now stays on until 60 seconds pass without new words or 10 minutes elapse. The earlier limits were 15 seconds and 2 minutes.

When dictation reaches either limit, the text is kept unsent, and the next tap adds to it. Daniel can therefore pause for most of a minute without the microphone turning off. If he pauses longer, or talks up to the 10-minute limit, his words wait in the prompt. He taps again to continue adding to the same text, then sends it when he is finished.